Prepaid usage credits are the balance that a Claude Console organization buys before it uses the Claude API. As the organization works, the credits are applied to its usage according to Anthropic's current pricing. Purchased credits cover three things: API access, playground usage and Claude Code. The purchase has to come first, because prepaid billing draws on credits that the organization already holds.